**Five-minute writes you did not request**

After web search is used in a Claude API request that already has prompt caching, extra tokens may be written to cache at a spot with no `cache_control` marker of yours. The API inserts this 5-minute write after server-tool results on its own, and it does not signal a broken prefix. To see how written tokens split between the 5-minute and 1-hour TTLs, read `ephemeral_5m_input_tokens` and `ephemeral_1h_input_tokens` under `usage.cache_creation`.